**Five mistaken beliefs about the Claude API context window**

**"It means everything the model learned."** The large corpus of data a Claude model was trained on is a separate thing. The context window is the model's working memory: all the text it can reference while generating a response, including that response itself.

**"Filling the window gives the best answers."** A larger window does let Claude handle lengthier and more complex prompts. Accuracy and recall degrade as the token count grows, however, and this decline is called context rot. Choosing what goes into the context matters as much as how much room there is.

**"Only my messages use up space."** The system prompt counts, and so do the tool definitions. Every entry in `messages` counts, including tool results, images and documents. Claude's output for the turn, extended thinking included, is counted as well.

**"Cached content doesn't take up room."** With prompt caching, the `usage` field of a response divides the input count among three fields, as in this illustrative excerpt:

```json
{
  "usage": {
    "input_tokens": 900,
    "cache_read_input_tokens": 64000,
    "cache_creation_input_tokens": 5100
  }
}
```

All three figures count toward the window, so this request placed 70,000 input tokens in context, not 900.

**"Tokens are the only ceiling."** One request can carry up to 600 images or PDF pages, or 100 on a model with a 200k-token context window. A request with many images or large documents might also reach the request size limits while it is still under the token limit.